Scaling the `cma-dispatcher` Deployment to one replica starts a dispatcher, the sandbox manager in a Kubernetes install of self-hosted Claude Managed Agents. During an upgrade from 0.16.0 or earlier, do it after new proxy or address settings have applied:

```bash
kubectl -n cma scale deployment cma-dispatcher --replicas=1
```

Run the command for each environment and change nothing except the namespace. Your own workers and your clients start again after the dispatchers.